**Q: Readiness checks for self-hosted Claude Managed Agents servers on Kubernetes: my job or the chart's?**

It depends on how traffic reaches the pods. The rule is that requests go only to servers that are ready. When your load balancer or ingress sends traffic through the `cma-server` Service, that Service already enforces the rule.

When the load balancer reaches the server pods directly, the check becomes yours. Configure it to probe this path on each pod:

```
/cma-server/readyz
```

Any pod that answers `503` must be skipped. Note that this is a different path from `/cma-server/healthz`, which you can call with `curl` from outside the cluster to confirm that the TLS front end works. The per-pod probe for routing decisions uses `readyz`.